Five skills whose names begin with `confluent-` appear together in one Claude marketplace listing on claude.com. Change Data Capture pipelines are handled by `confluent-cloud-cdc-tableflow`, Flink SQL by `confluent-cloud-flink-sql`, and provider integrations by `confluent-cloud-provider-integration`. New skills are authored with `confluent-skill-creator` and checked with `confluent-skill-reviewer`. The listing that names all five belongs to the Streaming Skills Plugin.